**Which Artifact setting changed**

A sales engineer complains to Aisha, the company's Claude administrator, that "something about Artifacts is different this week." He cannot say whether it concerns publishing, sharing outside the company or something else.

Aisha can narrow it down with the Compliance API, which reports these Artifact settings under separate names. She requests `GET /v1/compliance/activities`, opens the `ClaudeOrganizationSettingsUpdated` activities and checks each `updates` array for three types:

- `artifact_publishing_enabled` for the Artifact publishing setting
- `artifact_external_sharing_enabled` for the Artifact external sharing setting
- `artifact_presence_enabled` for the Artifact presence setting

All three carry `previous_value` and `current_value`, each a boolean or null. An entry like this one would show that external sharing was turned off:

```json
{
  "type": "artifact_external_sharing_enabled",
  "previous_value": true,
  "current_value": false
}
```